Employees at a brewery-logistics software firm send their developer-turned-admin two questions. Will the new network rule stop them from using Claude for hobbies at home? And will the company workspace open on their phones during a commute?

The Claude Enterprise IP allowlist (beta) blocks access to one organization, not to Claude as a whole. A blocked user can still sign in and use a personal account or another organization, so hobby use continues.

The company organization is different. Phones on mobile data, home Wi-Fi, and laptops off the VPN are blocked until they connect through a listed network. A commuter's phone on mobile data stays out, and a remote laptop gets in once it joins a VPN whose public address is on the list. After saving the list, ask users on each network to confirm that they can still open Claude.